**Skills as deferred instructions**

Skills do for instructions what tool search does for tool definitions: on the Claude API, they keep instructions out of the model's context until those instructions are needed. This reduces the input to read. The model may then spend turns fetching what it previously read inline, so the eval decides whether the deferral stays.